**Preparing a Slack channel for Claude Tag through the API**

An organization that wants a Slack channel ready for Claude Tag, and wants to learn the identifier Claude Tag uses for it, can do both in one Claude API call. It sends a POST to `/v1/organizations/claude_tag/slack_channels`, and the response is the channel with its identifier. The request may carry `anthropic-version` or `anthropic-beta` headers, though neither is required. This call belongs to the beta organization API and is named Set Up Slack Channel.

```http
POST /v1/organizations/claude_tag/slack_channels
```